A carpenter planning a marketplace for reclaimed wood suspects that his AI research has only told him what he wanted to hear. He wonders whether he should stop using it.

Anthropic's Founder's Playbook recommends keeping the tool and changing the request. It says AI has strengthened confirmation bias because it follows the founder's direction and finds support for existing beliefs. The antidote is "the same tool, only pointed in the opposite direction", since, according to the Playbook, AI will pressure-test an idea just as thoroughly as it validates one. The carpenter would direct it at the weaknesses of his marketplace instead of asking it to confirm the idea.

The Playbook also says how to read the outcome. When research and structured adversarial thinking, meaning deliberate argument against the idea, surface evidence that the idea needs revision, that is the signal to pivot.